**Storing a conversation now and resuming it later**

An application that saves Claude Fable 5.2 conversations for later replay has to preserve both what it sends and who sends it. The replay should run through the account that produced the conversation or a linked account, as blocks made by another account get dropped by the API. Cleanup code shouldn't strip or alter anything either, even items that appear blank. The items concerned are `thinking` blocks, which are passed back unchanged, empty ones included, with each turn.